**Activity in a session that is waiting on you**

You may notice that a session still gets work done although one of its tool calls needs something from you. That happens when the agent invokes tools from scripts, since other work can run alongside the waiting call. The feature responsible is called async tools. It belongs to Claude Managed Agents, which is in beta and uses the header value `managed-agents-2026-04-01`.